**Which CA may sign what the tunnel proxy presents?**

The signer has to be a certificate authority (CA) that is itself registered with the tunnel, and nothing may sit between it and the signed certificate: intermediates are excluded. The link must also show in the extensions, where the CA's `SubjectKeyIdentifier` is matched by an `AuthorityKeyIdentifier` on the signed certificate. In MCP tunnels on Claude Platform (research preview), these are requirements for a self-issued server certificate, the one shown by the proxy during inner TLS.